**Briefing: lastminute.com in the Claude marketplace**

The Claude marketplace carries a listing for lastminute.com at claude.com/marketplace/plugins/lastminute-com. The listing offers travel search and booking from inside Claude, and it has an "Add to Claude" link for adding the integration.

Three kinds of travel product are covered: flights, hotels and dynamic packages. A dynamic package, as the listing defines the term, is a flight combined with a hotel ("flight + hotel"). For each of the three, users can search, compare and book directly through Claude, and the offers come from a global network of airlines and hotel suppliers.

The listing also describes the data behind those actions. It says that the integration gives access to real-time flight and hotel data through Claude for travel planning. It names three benefits: instant price comparisons, flexible filters and intelligent recommendations. The search across flights, dynamic packages and hotels is described as "powered by lastminute.com." These descriptions are the listing's own claims about the integration.

Under its "Tools" heading, the listing names a single tool:

```
search_flights
```

The description and the tool list therefore differ in breadth. The description speaks of searching, comparing and booking across flights, hotels and flight-plus-hotel packages, while the tool list contains one entry, `search_flights`, whose name refers to flight search.